**Q: Our whole team will use the Motley AI plugin. My understanding is that anyone with a Motley account can change how a metric like revenue is defined. Correct?**

That isn't correct: editing semantic definitions in Motley requires the editor role. The Motley AI plugin, listed in the Claude marketplace, does let users set up and curate the semantic layer, which is the set of shared metric definitions, dimensions and table relationships that sits over a connected business database. Setting it up and curating it covers three activities: describing tables, defining metrics such as revenue or active customers, and verifying those definitions against real questions. Changing a definition such as revenue, though, depends on having the editor role.